Two OAuth scopes accompany each Zoom Events API endpoint for files, hubs, registrants, reports, sessions, speakers and ticket types. The first names an action and a resource after the `zoom_events` prefix, as in `zoom_events:read:session`. The second repeats it and adds a suffix, giving `zoom_events:read:session:admin`. A developer who knows the base form `zoom_events:<action>:<resource>` for one of these endpoints can therefore write its `:admin` counterpart. This pairing is laid out in the Granular OAuth Scopes reference that ships with the partner-built Zoom plugin in Anthropic's knowledge-work-plugins repository on GitHub.